**We run on Claude Platform on AWS. Do I just reuse the `api.anthropic.com` URL and a bearer key to list eligibility list versions?**

The AWS request looks different: it goes to a regional AWS host and is signed with SigV4, the AWS request signing scheme, using your AWS credentials.

```bash
curl -G https://aws-external-anthropic.$AWS_REGION.api.aws/v1/user_profiles/eligibility_lists \
    -H 'anthropic-version: 2026-10-21' \
    -H 'anthropic-beta: platform-efs-attestation-2026-11-05' \
    --aws-sigv4 "aws:amz:$AWS_REGION:aws-external-anthropic" \
    --user "$AWS_ACCESS_KEY_ID:$AWS_SECRET_ACCESS_KEY" \
    -H "x-amz-security-token: $AWS_SESSION_TOKEN" \
    -H "anthropic-workspace-id: $ANTHROPIC_AWS_WORKSPACE_ID" \
    -d 'policy=policy'
```

Alongside the version and beta headers, the call carries your session token in `x-amz-security-token` and your workspace in `anthropic-workspace-id`. Replace the `policy` placeholder with your list's policy attestation key. List Eligibility Lists is in beta and restricted to platforms that Anthropic has approved.